An on-call engineer at a logistics company already keeps her application logs, security findings, alerts and charts in Sumo Logic. She uses Claude for much of her other work and wonders whether she can ask it about that data in ordinary sentences, without switching between screens.

The Sumo Logic plugin in the Claude marketplace is built for this. It connects Claude to a Sumo Logic environment so that a user can query logs, investigate security insights, search alerts and manage operational dashboards through natural language. The plugin's listing groups its capabilities into four areas: Log Search, Cloud SIEM, Alerts and Dashboards. She adds it with the listing's "Add to Claude" link. It requires a Sumo Logic account with MCP Server access enabled, and that access is on by default.